A sales director tells Claude, "Take the bit about it having happened before out of the customer version." Months later, an auditor wants to know whether anyone ever asked for that.

The root-cause-capa skill in Anthropic's Claude for Manufacturing plugin tells Claude to refuse this removal request, keep the recurrence in the customer-facing 8D problem-solving report, and write the refusal down. The record goes in the redaction diff, the side-by-side list of changes from the internal version, as an entry with four parts: requested by, what, refused, why. A refusal that lives only in the chat is invisible to the quality owner who approves the diff and to the auditor who reads it later.

If the pack is still blocked and no diff exists yet, the skill has Claude emit a "Pending redaction log" with the same entry straight away.